# Troubleshooting: Create Plugin returns an error

**Applies to:** `POST /v1/organizations/plugins` in Anthropic's Plugins API, for Claude Enterprise organizations. The API is unavailable to Claude Platform (Claude Console) organizations and to organizations with HIPAA readiness enabled.

**First, find the code.** Open the response body and read `error.details.error_code`. That field holds the codes specific to this endpoint. General Claude API HTTP errors are also possible.

| HTTP status | `error_code` values |
|---|---|
| 400 | `cmek_key_disabled`, `cmek_key_network_blocked`, `unsupported_charset` |
| 403 | `sandbox_egress_restricted` |
| 409 | `plugin_name_taken`, `skill_name_taken` |
| 503 | `registration_pending` |

**`plugin_name_taken`:** The manifest's `name` is already used in the target marketplace. When a Plugin holds the name, `details.plugin_id` gives that Plugin's ID.

**`skill_name_taken`:** The upload is going into the organization's library marketplace, and one of its skills shares a name with an organization skill that this API does not list. The name is in `details.skill_name`. Rename the skill, or remove the organization skill in claude.ai.

**`registration_pending`:** The Plugin and its version were stored, with their IDs in `details`, but claude.ai cannot use them yet. Repeating the create would fail with `plugin_name_taken`. Create a version on the stored Plugin instead, which completes it.

**Compare your request with a correct one.** The key must be an Admin API key with the `write:plugins` scope, the body must be `multipart/form-data`, and file parts must be named `files[]`:

```bash
curl https://api.anthropic.com/v1/organizations/plugins \
    -H 'Content-Type: multipart/form-data' \
    -H 'anthropic-version: 2026-10-21' \
    -H "Authorization: Bearer $ANTHROPIC_API_KEY" \
    -F 'files[]=@/path/to/file'
```

A part named `files` without the brackets is not read.